An invoice-matching agent running on Claude Sonnet 5.5 gets the same nudge, "check the currency," each time any tool returns. The developer notices that the model sometimes pays the nudge no attention.

The frequency explains it. Claude Sonnet 5.5 can ignore the operator's own instructions and reminders as a prompt injection when they come after every tool result. The operator here is the developer who calls the Claude API.

This also covers turn-scoped system messages, the one-turn reminders that set `clear_at: "next_user_message"` and need the beta header `mid-conversation-system-clear-at-2026-08-21`. On Claude Sonnet 5.5, don't attach one to every tool result. Send a system message only when something has changed. If the currency check must always happen, enforce it in the code that runs the tools, because a system message doesn't guarantee that Claude follows an instruction.